**Our tester had to accept a $50 cap when linking to our Linked billing app. Surely someone with Billing access on their side can just lift it in the Claude Console?**

They can't while the app isn't live. The cap rules for Linked billing (Claude Platform OAuth, beta) apply to the customer's Admin and Billing members in the Console as well as to the person who links. As long as the app is in testing, in review, or not approved, none of them can remove the monthly spend cap or set it higher than $50 USD.

Going live doesn't lift it either. The cap saved during testing stays in place, and the customer can then raise or remove it.